# How to create a Message Batch on Claude Platform on AWS

A Message Batch bundles many Messages API requests into one submission. These steps create one with curl on Claude Platform on AWS.

1. **Build the URL from your region.** Send a POST request to `https://aws-external-anthropic.$AWS_REGION.api.aws/v1/messages/batches`, with `$AWS_REGION` set to the AWS region.
2. **Sign the request with AWS SigV4.** The request uses AWS credentials in place of an Anthropic API key. Pass `--aws-sigv4` with the region and the name `aws-external-anthropic`, pass the access key ID and secret with `--user`, and send the session token in `x-amz-security-token`.
3. **Write the body.** It holds a `requests` array. Each entry has a `custom_id`, which you choose and which must be unique within the batch, and `params`, the Messages API parameters for that request.

The complete command:

```bash
curl https://aws-external-anthropic.$AWS_REGION.api.aws/v1/messages/batches \
    -H 'Content-Type: application/json' \
    -H 'anthropic-version: 2026-10-21' \
    --aws-sigv4 "aws:amz:$AWS_REGION:aws-external-anthropic" \
    --user "$AWS_ACCESS_KEY_ID:$AWS_SECRET_ACCESS_KEY" \
    -H "x-amz-security-token: $AWS_SESSION_TOKEN" \
    -H "anthropic-workspace-id: $ANTHROPIC_AWS_WORKSPACE_ID" \
    -d '{
          "requests": [
            {
              "custom_id": "my-custom-id-1",
              "params": {
                "max_tokens": 1024,
                "messages": [
                  {"content": "Hello, world", "role": "user"}
                ],
                "model": "claude-opus-5-5"
              }
            }
          ]
        }'
```

The JSON after `-d` contains nothing specific to AWS. Anthropic's curl examples for the Claude API and for Google Cloud (Anthropic managed) send this identical body: one request with `custom_id` `my-custom-id-1`, `max_tokens` of 1024, a single "Hello, world" user message and the model `claude-opus-5-5`. The `requests` array accepts from 1 to 100,000 entries, so a larger batch repeats the same entry shape with a different `custom_id` each time.